**Drafting methods text from bench notes with Claude**

Scientists write up the method for every assay, and an AI drafts well from notes. Instructions for Claude can limit the job to a single assay, restrict the text to what the bench notes actually contain, and ask for a list of whatever is absent. That restriction is what allows the draft to be compared with the notes. In AI Fluency for Scientists (beta) on Claude Academy, this example of a well-scoped skill goes by the name "methods paragraph."